**I want a friendlier label on my custom skill than the `name` in its `SKILL.md`. Do I have to edit the file, and must the new label be one nobody has taken?**

No on both counts. When you create a custom skill for Claude Managed Agents (beta), you can supply the optional `display_name` field to set the label explicitly. It accepts up to 255 characters, and it doesn't need to be unique, so another skill in your workspace may already carry the same text.

The `name` field in `SKILL.md` serves as the display name only when `display_name` is omitted. Spelling differs by SDK: Java and PHP use `displayName`, while C# and Go use `DisplayName`.